To find out whether Anthropic has verified a Claude Ultra account, and therefore removed its temporary limit, the subscriber looks for something missing. The absence of a Current session bar means that verification is complete. That check is made on the usage page, reached by going to Settings > Usage.